# Where a deployment ends and a session begins

Claude Managed Agents separates the thing that starts work from the thing that does it. A scheduled deployment (a beta feature) holds a cron schedule and the configuration for starting an agent. A session is one execution of that agent. Several behaviors become predictable once this boundary is clear.

**Pausing acts on the deployment side.** It suppresses scheduled triggers that haven't happened yet. A session launched by a previous deployment run is unaffected and continues, and a developer can still start new sessions from the paused deployment through the `run` endpoint.

**Rate limits fall on both sides, with different owners.** If the attempt to create a session is rate-limited, the deployment records a `session_rate_limited_error` run straight away. There is no retry, and the schedule makes its next attempt at the following scheduled occurrence. If instead the session exists and one of its underlying API calls hits a rate limit, the session itself handles it.

**Stored data follows from what sessions are.** Sessions are stateful resources, and a transcript persists until the developer deletes it. A deployment that fires daily therefore leaves transcripts behind day after day unless they are deleted. Managed Agents, scheduled deployments included, is not eligible for zero data retention (ZDR). The single exception is self-hosted Managed Agents under Legacy ZDR.

**HIPAA status covers both sides.** Managed Agents is not eligible for HIPAA, and that status applies to all of its sub-features, so scheduled deployments share it. The endpoints to which this data handling applies are `/v1/agents`, `/v1/sessions` and `/v1/environments`.